**Troubleshooting: missing prompts and failed starts in the Claude Agent SDK for TypeScript**

**The `canUseTool` permission callback is set but does not run.**
Check whether the options also contain `allowedTools` or use `bypassPermissions`. Both shadow the callback. Version 0.3.198 added a runtime warning for this combination, so a project on an earlier version gets no such warning.

**File searches never reach `canUseTool` or hooks as Grep or Glob calls.**
Version 0.3.162 changed sessions on native builds to default to fast embedded `find`/`grep` search in Bash, as the interactive CLI does. The dedicated Grep and Glob tools stopped being registered in every session. Name them in the `tools` option or reference them in `allowedTools` to keep them. Because `allowedTools` shadows `canUseTool`, the `tools` option is the one to choose when the callback must see the searches.

**A background agent's tool calls are denied without any prompt.**
Auto-denial was the behavior before 0.3.186. That release made background agents forward permission prompts to `canUseTool`, added `agent_id` to `can_use_tool` control requests, and kept stdin open while background tasks run.

**A pending prompt vanished after the connection dropped.**
Call `Query.reinitialize()`, added in 0.3.195. It sends the initialize control request again and redelivers pending permission and dialog prompts after a transport gap.

**The native binary exists but fails to spawn.**
A likely cause is a libc mismatch, namely a musl binary on a glibc host. Version 0.3.178 made the spawn error explain this and suggest setting `options.pathToClaudeCodeExecutable`.